**Q: Our shop-floor export drops the prefix, so we see `4471B` where the ERP has `PN-4471-B`. What happens in Claude for Manufacturing's `data-consolidate` skill if there's also an `AX-4471-B`?**

That record is left unmatched by the punctuation step and handed to the plant. The step is rung 3 of the skill's normalization ladder, its ordered list of identifier cleanups. Rung 3 collapses `PN-4471-B`, `PN_4471_B` and `PN4471B` to one comparison form.

A lost prefix collapses too, but only where exactly one part on the `parts` tab matches once its prefix is dropped, and the prefix is then named in the log. With both `PN-4471-B` and `AX-4471-B` present, two parts would match, so the rung matches nothing. The record is reported with every candidate, and the plant says which one is right.